"The session's organization" and "another organization" are the two terms that the Claude API restrictions on `limited` networking sandboxes in Claude Managed Agents (beta) use for the owner of an API key. The first means the Claude organization that runs the session, with all of its workspaces included. The second means any other Claude organization, even a second one that your own company owns. Credentials from trusted organizations don't count as another organization's, except when a call triggers a Claude Code routine.